**What Claude Code shows when a region lacks your model ID**

If the model ID that Claude Code sends is unknown to Amazon Bedrock in the region you use, the request fails with status 400. To see which ID was refused, read the parentheses after `API Error`. A sample message is `API Error (us.anthropic.claude-sonnet-4-6): 400 The provided model identifier is invalid. Try /model to switch to us.anthropic.claude-sonnet-4-5-20250929-v1:0.` The wording that identifies this failure is `The provided model identifier is invalid`.